**`ListMcpResourcesTool` and `ReadMcpResourceTool` in the TypeScript Agent SDK**

`ListMcpResourcesTool` lists the MCP resources available from connected servers, and its `server` string is optional. `ReadMcpResourceTool` reads one specific MCP resource from a server and requires both `server` and `uri`.

```typescript
type ListMcpResourcesInput = {
  server?: string;
};

type ReadMcpResourceInput = {
  server: string;
  uri: string;
};
```

The tool names end in `Tool`, while the input type names leave that suffix out.